**Q: Is there a CSV of daily spend, or of credits added, in Claude for Government?**

There is one of each, provided you can see the credit panel on the **Analytics** page. The panel is in the **Self-managed tiers** view and appears if your organization manages its billing account or is the only organization on it, and tenant administrators see it either way.

The **Download** menu then offers two extra files with their own date ranges. **Credit burndown** lists the account's daily spend for the last 30 days, or for 90 days when you select the **90 days** window. Choosing **24 hours** still gives you 30 days. **Credit top-ups** lists the credits added to the account.